**Q: Our group always checks liability motifs first. Which ones does Binder Gauntlet count, and does it care where they sit on the protein?**

A: The Binder Gauntlet chemical-liability descriptors count Asn-Gly, Asn-Ser, Asp-Gly, Asp-Ser, Asp-Pro, N-X-S/T sequons and N-terminal Gln, and they report the total. Position matters for a subset. Asn-Gly, Asn-Ser, Asp-Gly and Asp-Ser sites are also tallied when they are exposed and when they sit in the interface, and Met and Trp are tallied the same two ways. The group also gives the cysteine count and the cysteines that are unpaired in the structure. "Exposed" means relative accessibility ≥ 0.20 in the binder alone, and an interface residue loses at least 1 Å² when the partner is present.